While wiring Claude security results into a car-rental company's operations dashboard, a developer wrote a branch for "good" and a branch for "bad". He needs the full list of outcomes and what the two main ones mean.

Security posture in claude.ai gives each control, a recommended setting or practice, one of four results: `passed`, `failed`, `not_attested`, or `descriptive`. The Compliance API's current-results endpoint returns it in `rating`.

The two main results can come from a check or from an attestation, which is a person's recorded statement about the control. `passed` means that the control meets the recommended value, or that an attestation of Completed or Accepted risk is in effect. `failed` means that it does not meet the recommended value or is attested as Failed (`control_failed`). His code needs branches for the other two results as well.